Event Subscriptions is where a Zoom Marketplace app chooses which events it receives, according to the WebSockets event reference of the Zoom plugin for Claude. The steps are to go to **Feature** → **Event Subscriptions**, select **WebSockets** as the method type, check the events the app should receive, and save the subscription.